WisdomAI, a Claude marketplace plugin for governed enterprise data, works across data platforms, sources and deployment environments, according to its listing. One of those environments is fully on-premises, meant for regulated data that cannot leave the customer's environment. The listing states that the harness (WisdomAI's runtime component), the context and query execution stay behind the customer's firewall, and that only the answer crosses.